**Q: Does the ai-governance-legal cold-start interview cover board escalations or public AI pledges?**

Both come up in Part 4, "Governance and escalation," of the `cold-start-interview` skill in Anthropic's ai-governance-legal plugin. Claude is told to ask whether anything over AI has been escalated to the board or C-suite in the last year. It then moves to external commitments: whether the company has signed any voluntary AI commitments, adopted industry standards, or published a customer-facing AI principles page, and whether it publishes an AI transparency report or has public AI principles.